**Beyond build, iterate and db, what else does the Lovable plugin expose in Claude Code? I'm mainly after edit history and hooks into other tools.**

Both are available. In addition to its three main commands, `/lovable:build`, `/lovable:iterate` and `/lovable:db`, the Lovable plugin gives Claude Code access to the full Lovable MCP toolset, meaning the tools offered by the official Lovable MCP server that the plugin bundles. That toolset includes project inspection, edit history, analytics and file uploads. It also includes external integrations with Linear, Notion and Slack. The slash commands cover the most common workflows, while the wider toolset handles tasks like these.